`tools` and `allowed_tools` are separate fields on `ClaudeAgentOptions` in the Python Claude Agent SDK. The first decides which built-in tools exist for the agent at all. The second decides which tool calls run without a permission prompt. In the Claude Cookbook scheduled repository reviewer, `tools` is limited to `Read`, `Glob` and `Grep`, which leaves the reviewer with no write tool.

```python
from claude_agent_sdk import ClaudeAgentOptions

READ_ONLY_TOOLS = ["Read", "Glob", "Grep"]
options = ClaudeAgentOptions(tools=READ_ONLY_TOOLS)
```